Two Claude Enterprise organizations can't share one key for managing their IP allowlists through the Admin API (beta), because a key reaches only the list of the organization it was created in. A network team serving both would ask each organization's primary owner for a separate credential. Each primary owner makes it in claude.ai, within the right organization, and the credential type is an Enterprise Admin API key.